**Saw `output-300k-2026-03-24` in a colleague's batch script. What's it for, and which models honor it?**

That string is a beta header that raises the output ceiling on the Message Batches API to 300K tokens. For Claude Opus 4.7, the regular limit on the synchronous Messages API is 128K output tokens, and the 300K limit is a beta capability that applies to batch requests sent with this header.

The models that support up to 300K output tokens in batches with the header are Claude Opus 5.5, Claude Opus 5, Claude Sonnet 5.5, Claude Sonnet 5, Claude Haiku 5.5, Claude Opus 4.8, Claude Opus 4.7, Claude Opus 4.6 and Claude Sonnet 4.6. Compare your colleague's model against that list.